**Q: People keep saying "primitives" when they talk about MCP. Is that just another word for tools?**

Tools are only one of them. In the Model Context Protocol (MCP), primitives define what clients and servers can offer each other: the types of contextual information that can be shared with AI applications and the range of actions that can be performed. They are the most important concept in the protocol.

MCP defines three core primitives that servers can expose. Tools are executable functions that an AI application invokes to perform actions. Resources are data sources that supply contextual information. Prompts are reusable templates that structure interactions with language models. Clients can expose primitives too; elicitation, which lets a server request information from the user, is one.